Pane pinning, which keeps the Claude for Outlook pane open between emails, is not offered everywhere. Microsoft states that it is available in Outlook on the web, in both new and classic Outlook on Windows, and in Outlook on Mac. Microsoft also states that it is unavailable in Outlook.com and for appointments and meetings. When no pin is shown, remain on the same email or event until Claude has finished.